**Which style wins when two project folders use the same name**

Suppose a repository defines a style at its root, and a subdirectory defines another under an identical name. With that subdirectory as the working directory, Claude Code picks the subdirectory's version, because the nearest definition wins a name conflict. Both locations are read, since loading covers each level from the working directory up to the repository root. The rule governs project output styles, which Claude Code finds in directories named `.claude/output-styles/`.